# Timeline of an overnight migration that reaches the tool use limit

This walkthrough follows the primary thread of a Claude Managed Agents session (beta header `managed-agents-2026-04-01`) with async tools. With async tools, the agent uses its tools through scripts, and each tool use inside a script is a call.

**Evening.** The agent starts a script that rewrites files one directory at a time.

**The stop.** The turn reaches the tool use limit, reported as `tool_use_limit_reached_error`. The compaction limit reports `compaction_limit_reached_error` and would play out the same way. Neither stop blocks new calls on the primary thread, so the script keeps working. As after most stops, it has no time limit, the thread shows `running`, and runtime accrues.

**The pause.** The script prints a great deal that the agent hasn't read, and the server pauses it. No call is waiting for the developer's answer, so the thread doesn't go idle. It stays `running` until a message or an interrupt arrives.

From here there are three endings:

1. **The developer sends a message.** After this stop a message leaves scripts open, and the agent can read it before they end. The API would reject the message if the workspace didn't allow the session's inference geography at that time.
2. **The developer interrupts the agent.** An interrupt is the way to end scripts that are still open after a stop.
3. **Nobody acts.** After a few hours with neither input, the server sends a `session.error` event, and the thread goes idle with `retries_exhausted`.

The pause resolves differently in two cases. On a subagent's thread the server ends paused scripts, and it also ends them on the primary thread after an `exhausted` error from outside a model request (a `session.error` whose `retry_status` has the type `exhausted`).